# Code review: a health monitor for an EFS customer-owned bucket

**Context:** Our workspace uses Enterprise Frontier Safeguards (EFS, in beta) with customer-owned storage, so its Sealed Safety Data goes to our Google Cloud Storage bucket. This change adds a monitor written with the Python SDK and the Admin API.

```python
import anthropic

client = anthropic.Anthropic()

storage = client.beta.organization.external_storage.retrieve(
    "estrg_01SDCCSbTxrXDpWc1phhtcfK"
)

if storage.status.type == "active" and storage.status.healthy:
    print("bucket OK")
```

**Comment 1, approved.** The call is right. It retrieves the External Storage, Anthropic's record of our bucket, and `storage.status.type` holds the status.

**Comment 2, blocking.** The message "bucket OK" claims too much. For `available` and `active` buckets, `status.healthy` reports only whether the latest check passed, and it can remain `true` after the bucket has stopped working. A `false` value matches **Failed last check** in the Claude Console, but `true` proves nothing about current writes.

**Comment 3, blocking.** Base the monitor on new objects under `slab/`. The bucket's status and email are both unreliable as warnings. The listing uses the `bucket_name` and `organization_id` from our apply command:

```bash
gcloud storage ls gs://acme-claude-retention/8a3f2c1e-5b7d-4e9a-a1c6-2f4e8d0b7c35/safeguards-data/slab/
```

The same command, run after test requests, confirms arrival for a newly attached workspace. If it keeps stopping with "One or more URLs matched no objects." at that stage, we contact our Anthropic account team.

**Comment 4.** Add a line to the alert text telling the on-call engineer to notify the Anthropic account team as soon as a failure is noticed.